**Laptop testing and a backend job for EFS onboarding**

*I tried the EFS user profile calls by hand and now want a scheduled service to make them. What should each setup log in with?*

For Enterprise Frontier Safeguards (EFS) onboarding calls on Claude Platform, meaning the user profile and eligibility list calls, the credential depends on where the call runs. While you work on your own machine, use CLI sign-in. When a workload such as your scheduled service makes the calls, give it a Workload Identity Federation token that has the `workspace:developer` scope. Either credential can be for any workspace in the organization that carries your customers' traffic.